**Do Opus and Sonnet ask for missing tool parameters?**

*We're picking between an Opus and a Sonnet model for a Claude API assistant with tools. Our users often leave details out. Will both models ask follow-up questions?*

The two families differ. Suppose a tool has a required parameter and the user's message doesn't contain enough to fill it. Claude Opus is far more likely to notice the gap and ask the user for the value. Claude Sonnet may ask as well, and prompting it to think before it outputs a tool request makes asking more likely. However, Claude Sonnet may instead infer a reasonable value and make the call with it. These are tendencies of the Opus and Sonnet families, not guarantees about any single request.